**Monthly Claude Team billing: which headcount is the charge based on?**

It is based on seats. A monthly Claude Team plan is charged for the number of seats on the plan at the beginning of each billing cycle. With 10 seats on the plan on the first day of the cycle, you are charged for 10 seats that day. Removing members in the middle of the cycle brings no immediate credit or refund; their seats simply become available to assign to other team members. Changes in the other direction are handled differently, since adding members or upgrading seats mid-cycle is charged immediately as a prorated amount.